**Planning the Console step with HIPAA readiness switched on**

*Q: Our rollout checklist for the "Continue with Claude" dialog ends with "submit the connector in the Claude Console." I just noticed that our Console organization has HIPAA readiness. Does that last line still stand?*

Replace it with "contact Anthropic support." HIPAA readiness is one of the data settings that keep a Claude Console organization from submitting connectors in the Console, so yours has to go through support instead.

The feature on your checklist is sign-up from your connector, which shows people a dialog box in Claude with **Continue with Claude** when they add your connector. That dialog box stays off for your listing until you ask Anthropic to turn it on. Signing in with Claude is a Beta Service, so endpoints, parameters, and behavior can change during the beta.